**I own a property and can't decide between short-term and long-term renting. Do I have to gather all the market numbers before Claude can model it?**

No, Claude can do the research as well. It can look up real market data online, such as current rental rates, occupancy trends and local regulations, and then use file creation to build those numbers into a multi-sheet spreadsheet model. You get the research and the analysis in one go.

The model is dynamic: when you change any input, all the formulas update automatically. That lets you try a different rent or occupancy figure and see how the comparison shifts, starting from numbers that reflect what is happening in the market now.